**Briefing: what the `matter-workspace` skill instructs Claude to do**

The `matter-workspace` skill is part of the Litigation Counsel plugin, `litigation-legal`, published in the GitHub repository anthropics/claude-for-legal. It serves multi-client practices that need to create, list, switch, close or detach the active matter. Its instructions to Claude come in a set order.

1. **Check the configuration.** Claude first reads the practice profile at `~/.claude/plugins/config/claude-for-legal/litigation-legal/CLAUDE.md` and confirms that `## Matter workspaces` is populated.

2. **Handle the disabled state without an error.** If `Enabled` is `✗`, the skill treats this as the expected state for in-house users and gives Claude this message to deliver: "Matter workspaces are off — you're configured as an in-house practice with one client, so the plugin works from practice-level context automatically. If you actually work across multiple clients, re-run `/litigation-legal:cold-start-interview --redo` and select a private-practice setting. Otherwise, you don't need `/matter-workspace` at all."

3. **Pick the action.** The command accepts `<new | list | switch | close | none> [slug]`, and Claude dispatches on the first token of `$ARGUMENTS`.

4. **Confirm before writing.** The user is shown what changed and asked to confirm before anything is written.

One standing limit applies throughout. The skill states that it never reads across matters unless `Cross-matter context` is `on` in the practice-level CLAUDE.md, the same file that Claude reads in the first step.